On a whiteboard at a hotel group, an engineer draws two boxes for the guest-messaging assistant on the Claude API: "bring our own encryption key" and "see when Anthropic staff view messages." She can't decide which way the arrow between them points.

The second box is Access Transparency, which writes `anthropic_access` events to the Compliance API Activity Feed when Anthropic personnel view covered content. The first is customer-managed encryption keys (CMEK). Access Transparency does not require CMEK, so an eligible organization can request it through its Anthropic account representative without setting up a key.

A link does run in the other direction: attaching a customer-managed key can turn Access Transparency on. If the hotel group adopts CMEK first, the representative can confirm whether the feature is enabled. Access Transparency can't be turned off in the Claude Console or through the API.